# Release checklist: from prototype tool loop to production client

A prototype for Claude Managed Agents (beta, header `managed-agents-2026-04-01`) often opens one stream, answers each `agent.custom_tool_use` event, and exits in Python with this case:

```python
case "session.status_idle" if event.stop_reason.type != "requires_action":
    break
```

The guard keeps the loop listening while calls are pending. Check the following before shipping.

- [ ] **Dropped streams and restarts.** The simple loop handles neither. In Python, TypeScript, or Go, consider the SDK's tool runners, which reconnect for you.
- [ ] **Other tool kinds.** The loop sends no confirmations for built-in or MCP tools.
- [ ] **Calls that close during approval.** An interrupt or another client's denial can close a call while a person is deciding, and the simple loop runs the tool anyway.
- [ ] **Pending list after a reconnect.** Read `stop_reason.event_ids` from the latest `session.status_idle` event.
- [ ] **Calls to skip.** Leave a call alone if its session thread has terminated, or if the thread already shows an `agent.tool_result` or `user.custom_tool_result` for it that you did not send.
- [ ] **Earlier approvals.** `evaluated_permission` stays `ask` after you approve. Search the session's events for your own `user.tool_confirmation` before sending another.
- [ ] **Async tools: timing.** These let the agent continue while a call waits, so the `requires_action` idle event may come much later or never. Answer on the tool-use event.
- [ ] **Async tools: completeness.** The idle event's ID list can be incomplete when you reconnect, so also answer calls in the event history that still wait for you.
- [ ] **Async tools: repeats.** Several idle events can list one call. Run it once. The server accepts a second result for it, but that result has no effect.